`cma-server export-issuer` produces the public key files for agent identity in self-hosted Claude Managed Agents, the feature that signs tokens naming each agent. It is run with the issuer URL and the signing key file set as environment variables:

```bash
CMA_AGENT_IDENTITY__ISSUER=https://agents.example.com \
CMA_AGENT_IDENTITY__KEY_FILE=./agent-identity/signing-key.pem \
  ./cma-server export-issuer -out issuer-files
```

The public keys are written to `issuer-files/.well-known/`. Serve the `issuer-files` directory at the root of the issuer's hostname, using the content type `application/json`.